**Worked Example: Turning On EFS on Two Platforms**

Consider an eligible enterprise that uses Claude internally through both the Claude Platform and Amazon Bedrock. It adopts Enterprise Frontier Safeguards (EFS), Anthropic's public beta in which automated safety monitoring searches many requests for patterns of misuse, using data held in the customer's own storage.

**Stage 1: the Claude Platform bucket.** The company adds a new bucket. It usually takes effect within 10 minutes, but it can take longer, and until it does, data might go to Anthropic-managed storage. The three EFS guarantees (zero data retention, no operator human review and no training on customer data) apply only once EFS is live with the company's own bucket.

**Stage 2: the Bedrock bucket.** On Amazon Bedrock, EFS goes live only when the company connects its own Amazon S3 bucket. Prompts and responses sent earlier than that are copied by Bedrock into storage that AWS manages.

**Stage 3: EFS is live.** With its own buckets in effect, the company's inputs and outputs are not accessed by Anthropic personnel or by cloud provider personnel. Only automated safety monitoring can access that data. This is the "no operator human review" guarantee.

**Stage 4: a risk is found.** Automated safety monitoring creates a Safety Case for the company to review. Its staff can read the case from cloud storage or through an API, or integrate cases with a security information and event management system. The inputs and outputs themselves are not part of the Safety Case.